`organization_id`, set inside `provider "anthropic"`, ties a configuration for the Anthropic Terraform provider (beta) to a single organization:

```hcl
variable "organization_id" {
  type = string
}

provider "anthropic" {
  organization_id = var.organization_id
}
```

The pin is enforced on every plan. Each one verifies that the credentials in use belong to the named organization. If they belong to a different organization, the plan refuses to proceed.